An MCP server shows up on a Managed Agents agent object as a small record with a name, a type and an address. One sample record is `{"name": "example-mcp", "type": "url", "url": "https://example-server.modelcontextprotocol.io/sse"}`, where the word `url` serves both as the value of `type` and as the key holding the address. Records of this shape fill the `mcp_servers` array in the sample response of the Claude API's beta Create Agent endpoint, `POST /v1/agents`.